A café owner named Inès wants Claude to reorder supplies every Sunday night and email her suppliers automatically while she sleeps. She already uses Claude for a weekly summary and assumes that ordering is the natural next step.

Scheduled tasks in Claude Cowork repeat work on a schedule, but this plan is one to avoid. These tasks run when nobody is watching, so a person should not schedule tasks that:

- access sensitive files,
- send messages on their behalf,
- make purchases, or
- take other actions that are difficult to undo.

Her idea includes both purchases and messages sent in her name. A better fit is a weekly report: Inès schedules a task that compiles data from her stock spreadsheet into a formatted summary every Sunday night. On Monday she reviews the result, then places the orders and emails the suppliers herself.